**Am I right that /triage-nda is only meant as a first screen, and that I should still ask a lawyer about anything I'm unsure of?**

Yes. The triage-nda skill, in the Legal plugin of Anthropic's knowledge-work-plugins GitHub repository, tells Claude to always note that the triage is a screening tool and that counsel should review any items the user is uncertain about. Because the instruction says "always", it applies whether the NDA is classified GREEN (standard approval), YELLOW (counsel review) or RED (full legal review). The skill separately states that it assists with legal workflows but does not provide legal advice, and that qualified legal professionals should review all analysis before it is relied upon.